**Q: Each record my tool returns includes a base64 image and the full text of a document. Fine to send all of that in the first response to my MCP App?**

Avoid it. Base64-encoded images, complete document text and extensive logs are large blobs, and they can push a tool result past the threshold of approximately 150,000 characters in claude.ai and Claude Desktop. Beyond that size, if Claude's code execution sandbox is active, your MCP App is handed a pointer to a stored file in place of its structured content and never hydrates.

Defer the heavy material. Put just identifiers or previews in the initial result, and offer a separate tool that retrieves the full image, document or log when it is needed.